The Yardi Deal Manager plugin connects a user's commercial leasing data in Yardi Deal Manager to Claude for conversational questions. According to its Claude marketplace listing, all interactions through the plugin operate within the security and governance controls of the user's existing Yardi configuration. The statement is worded to cover all interactions.